**The two blocks that close a programmatic run**

`code_execution_tool_result` and `text` are the two blocks, in that order, in the last response of a programmatic tool calling workflow on the Claude API. Programmatic tool calling lets Claude call your tools from code running in a container, and it needs code execution tool version `code_execution_20260120` or later. The first block reports the finished code execution. The second is Claude's reply to the user. This response arrives after the code completes and carries `stop_reason: "end_turn"`.

```json
{
  "content": [
    {
      "type": "code_execution_tool_result",
      "tool_use_id": "srvtoolu_abc123",
      "content": {
        "type": "code_execution_result",
        "stdout": "Top 5 customers: [...]",
        "stderr": "",
        "return_code": 0,
        "content": []
      }
    },
    { "type": "text", "text": "I've analyzed the purchase history from last quarter." }
  ],
  "stop_reason": "end_turn"
}
```